**Worked example: twelve small buckets and one breadth pass**

Suppose a reference file that guides a Claude-powered coding assistant is being hill-climbed, meaning changed round by round against a fixed eval. The test score has stayed within noise for three rounds, so the next round categorizes the remaining train-split failures instead of editing content. In this hypothetical run, 18 failures remain:

| Group | Dimensions | Failures each | Covered in the file? |
|---|---|---|---|
| A | 6 | 2 | No |
| B | 6 | 1 | No |

No dimension stands out, which explains why earlier rounds left these alone. The per-round analyzer looks for the "single behavior that most often costs the grade," so it works from the worst bucket down, and buckets worth one or two cases never come up.

The table meets the conditions for a breadth pass: roughly a dozen dimensions, at most two failures each, and no coverage for any of them. The team drafts minimal coverage for all twelve in parallel, applies the drafts at once, and runs the eval a single time. Against a tail like this, that one round covers more ground than ten rounds of the serial loop.

A teammate objects that twelve simultaneous edits violate the loop's rule of one change per round. The violation is deliberate, and three things justify it. The dimensions are independent of each other. The question being asked is coverage, not attribution of an effect to a particular edit. And no single dimension would shift the score enough to be measured alone.

Had the content already existed in the file without being reached, the failures would be structural, and the fix would be reorganizing the file rather than adding more text.